Proposal #1391, the tool-specific async design that preceded Model Context Protocol (MCP) proposal SEP-1686 (created 2025-10-20), was rejected partly for its implementation cost. According to SEP-1686, it required more complex capability negotiation and version handling. Servers would have needed to filter their tool lists based on client capabilities, and SDKs would have needed to manage different invocation patterns for synchronous and asynchronous tools. SEP-1686 expected this complexity to ripple through every layer of the implementation stack.